# Glossary of Claude Tag setting terms

These entries apply to the Claude Tag API, which is in beta and limited to Claude Enterprise organizations. Bold labels are the ones shown on a channel's page at **Organization settings > Claude Tag** in claude.ai.

**Claude Tag scope.** The Claude Tag documentation's name for a level at which settings exist. From nearest to broadest, the levels are the channel, its workspace and the organization's Slack defaults. A code channel (one started from another channel) or a channel shared across an Enterprise Grid can have one more.

**`enabled`.** A boolean for whether Claude is on, labeled **Enable Claude Tag in this channel**.

**`environment_id`.** Where sessions run, labeled **Environment**. It takes the ID of an active environment (`env_`) or of a self-hosted runner pool (`ccpool_`), and restricted pools have separate rules. Java spells it `environmentId`, PHP `environmentID`, and C# and Go `EnvironmentID`.

**`guest_policy`.** An object that controls what Claude does while a Slack guest is in the channel, labeled **How should Claude work in channels with guests**. Java and PHP use `guestPolicy`; C# and Go use `GuestPolicy`.

**`model`.** The default model for new sessions and for sessions already running, labeled **Model**. It accepts a model ID or a model line.

**Model line.** A value such as `opus`, accepted in place of a model ID. Either form must be usable by your organization with Claude Tag.

**`reply_mode`.** An object that controls how Claude takes part in the channel, labeled **How Claude participates**. Java and PHP use `replyMode`; C# and Go use `ReplyMode`.

**Write-time check.** The API validates the model and the environment only when you write them. If either changes afterward, responses still return the stored value.